Marco's Model Context Protocol (MCP) server prepares catering orders as background jobs and sometimes has three questions open at once. Answers arrive untidily: one client sends a single answer, and another resends something it already answered. He needs a policy for both cases.

The MCP Tasks Extension (SEP-2663, created 2026-04-27, Final) supplies one. A task's open questions are keyed entries in `inputRequests`, and clients reply with `inputResponses` in `tasks/update`. A server SHOULD ignore any response mapped to a key that is not currently outstanding for the task. That covers keys that were never issued, keys already answered and keys whose request has been superseded.

A server MAY also accept a partial set of responses, meaning a strict subset of the outstanding keys. Marco drops the resent answer and chooses to accept the single one. SEP-2663 preserves the accepted design; the current MCP specification is authoritative.